**An inventory of names in a Claude Enterprise MCP tunnel stack on Kubernetes**

One chosen name spreads across several Kubernetes objects when the MCP tunnel stack is deployed with Helm or Argo CD. Knowing where it lands explains most of the naming rules.

*The name itself.* Setup steps and commands are written for an install called `mcp-tunnel`. When an install with that name already exists, a newcomer needs a different one, such as `mcp-tunnel-3`, because installing under the old name can replace the stack that is running. For a Helm release, the new name still has to include the string `mcp-tunnel`. Without it, the Deployment, Secret, and Job names begin with `<release-name>-mcp-tunnel`, and the documented commands look for objects that aren't there.

*Where Helm uses it.* The release and the namespace both take the new name, and so does the Secret that holds the certificates. The working files need separating too: a new directory leaves the first install's `values.yaml` and `rendered.yaml` in place.

*Where the certificates' Secret comes from on Argo CD.* The setup component stores the certificates in a Secret named after the Application. That component runs at every full sync, with two exceptions: `setup.skip` is `true`, or you supply your own server certificate. If a setup token is how the certificates get created, only the runs up to the first success call the API, and syncs after that succeed with no token present.

*The Secret that you own.* An install that uses your own certificate authority (CA) has a second Secret, the one for the CA. Don't confuse it with the Secret that the setup component writes. It belongs outside the Application's manifests, because inside them a prune or a cascading delete could take it away.